A Java developer joins a team building a ski-resort lift-status assistant. Instead of AWS keys, he is given a single secret string for Amazon Bedrock and wonders where it belongs.

The string is a bearer token, which authenticates with Bedrock in place of AWS credentials. Anthropic's Java SDK accepts it in two ways, and both produce a backend passed to `AnthropicOkHttpClient.builder().backend(...)`.

```java
// Option 1: set AWS_BEARER_TOKEN_BEDROCK, then use fromEnv()
AnthropicClient client = AnthropicOkHttpClient.builder()
    .backend(BedrockBackend.fromEnv())
    .build();

// Option 2: provide the token programmatically
client = AnthropicOkHttpClient.builder()
    .backend(BedrockBackend.builder()
        .apiKey("your-bearer-token")
        .region(Region.US_WEST_2)
        .build())
    .build();
```

`fromEnv()` picks the token up from the `AWS_BEARER_TOKEN_BEDROCK` environment variable, while the builder takes token and region in code. `BedrockBackend` comes from `com.anthropic.bedrock.backends` and `Region` from `software.amazon.awssdk.regions`. For models numbered 4.6 or lower on `bedrock-runtime`, pin the last major SDK version before API version `2026-10-21`, because requests sending that version can return a 400 error.